**A dedicated AWS account for Claude Code**

A dedicated AWS account is the recommended home for Claude Code when it runs through Amazon Bedrock. Creating one simplifies two administrative jobs: cost tracking and access control. The general prerequisites still apply to that account, which means Amazon Bedrock access must be enabled, the Claude models you want must be accessible, and the appropriate IAM permissions must be in place.